**Claude in Chrome safety: what the product enforces compared with what Anthropic asks of users**

Anthropic divides the safety of Claude in Chrome, its browser extension, between built-in controls and recommended habits. The division follows from its account of the threat. Browser AI, Anthropic warns, faces unique risks such as prompt injection attacks, in which instructions hidden on a web page try to steer Claude into actions the user never intended, for instance sharing bank information or deleting important files.

| | Built into the product | Left to the user |
|---|---|---|
| Money | Purchases and financial actions wait for the user. | Anthropic recommends skipping banking and financial transactions. |
| Irreversible or sensitive work | Claude stops before other "one-way doors" as well. | Health records, password management, sensitive personal data and credentials one wouldn't share should be avoided. |
| Which sites | On Team and Enterprise, admins set allowlists and blocklists. | Users should start with trusted sites and familiar workflows. |
| Whether to use it | On Team and Enterprise, admins turn the extension on or off org-wide. | Use must comply with Anthropic's acceptable use policy. |

The right-hand column matters because Anthropic does not claim complete protection. It says the built-in defenses have been tested against real attacks, yet "they aren't foolproof." It gives two reasons: attack vectors are constantly evolving, and Claude may hallucinate, leading to unintended actions. To let people make informed decisions, Anthropic has shared its testing results, including possible attack scenarios.